Before a workshop on managing Claude Platform as code, the organizer at a drone-mapping company has to email attendees what to install. One group will only handle organization resources. The other group will build agents that label aerial photos.

For the Anthropic Terraform provider (beta), both groups need two tools on their laptops:

- Terraform, at version 1.11 or later
- The `ant` CLI, the command-line tool whose `ant auth login` command signs in at a terminal

The third requirement is conditional. An organization with access to Claude Managed Agents matters only if the configuration contains Managed Agents resources, such as `anthropic_beta_agent` or `anthropic_beta_environment`. The photo-labeling group therefore needs that access, while the group working with organization resources can go ahead without it. Anyone still on a Terraform release older than 1.11 has to upgrade first.